**The stdin document in the `ant` CLI**

A stdin document is a JSON or YAML request body passed on standard input to `ant`, the command-line tool for the Claude API. It supplies the full body: the CLI sends every field in the document, including nested fields that match no flag. The document can be combined with flags on the same command. The CLI merges the two sources of fields, and flags take precedence over the document.